An organization that mandates a launcher for Claude Code needs its choice to hold even if a user tries to substitute another. Suppose the administrator deploys `/opt/corp/launcher`, while a user writes a different path into `~/.claude/settings.json` or exports one in the shell. Claude Code's self-spawned processes still go through `/opt/corp/launcher`, provided the administrator's value was delivered in managed settings, which win over both user sources for `CLAUDE_CODE_PROCESS_WRAPPER`. The variable needs v2.1.208 or later, and Windows ignores it.